Users of Wei's travel-booking assistant complain that some requests feel slow. The assistant runs on Claude Managed Agents, and Wei has been wrapping his own timers around calls to find out where the time goes in a session.

The beta List Session Threads endpoint (`GET /v1/sessions/{session_id}/threads`) reports timing for the session's threads. In Anthropic's example response, the thread carries a `stats` object with three fields, all named in seconds:

```json
"stats": {
  "active_seconds": 0,
  "duration_seconds": 0,
  "startup_seconds": 0
}
```

Wei calls the endpoint with the header `anthropic-beta: managed-agents-2026-04-01`, loops over the `data` array and logs `active_seconds`, `duration_seconds` and `startup_seconds` beside each thread's `id`. That gives him a row per thread, so he can compare the primary thread with its children.